One table or two? A developer at a wind-farm operator is designing storage for Claude's Slack configuration, which exists both for whole workspaces and for individual turbine-site channels.

One table works. In the Claude Tag API, a beta for Claude Enterprise organizations only, channel and workspace objects have the same fields: their IDs, their settings with the sources of those settings, and when they were set up and last changed. The differences are small:

| | Channel | Workspace |
| --- | --- | --- |
| `type` | `slack_channel` | `slack_workspace` |
| Contents of `slack` | Slack's `workspace_id` and `channel_id` | `workspace_id` only |
| Schema | `beta_claude_tag_slack_channel` | `beta_claude_tag_slack_workspace` |

The developer stores `type` to tell the rows apart and makes the `channel_id` column optional, since workspace rows have no value for it.